Before a launch, the developer of a real-estate listing assistant wants to switch on a few "harmless" speedups without testing: reuse the repeated prompt, change how thinking is shown, and restructure the agent's loop.

No latency lever on the Claude API is free. Prompt caching's gain in seconds can be too small to see. A display setting can delay the first text. A change to the agent loop can move seconds in either direction. A change that adds no dollar cost can still alter answers.

Each of his three changes therefore needs two checks on this workload: the project's eval showing that quality held, and a measurement showing that the wait fell. He should time the current setup beside each change in the same run, because latency varies with traffic load and time of day. Making the changes one at a time lets him revert each alone.